A developer's script lists the projects and skills shared with people who haven't joined the organization yet. It crashes on one record because it reads `role` from every share activity. The record concerns a contractor whose share was withdrawn before her start date.

That record is a `pending_share_revoked` activity from the Compliance API endpoint `GET /v1/compliance/activities`. It means that a pending share of a project or skill was revoked before the invitee joined the organization. It includes `invitee_email` (the address the share had been created for), `resource_id` (the tagged ID of the resource that was shared) and `resource_type` (the type of that resource).

It has no `role` field. Of the two types, only `pending_share_created`, recorded when the pending share is made, carries `role`. The fix is to check `type` first and read `role` only when it is `pending_share_created`.